The `offline_access` scope stays out of the sign-in request that your authorization server sends to `auth.claude.com` while someone signs up with Claude from your connector (beta). A new sign-in that includes it can end the refresh token your product holds for that person. The scope still has a place: when you want a refresh token, put `offline_access` in `scope` at the moment the person signs in from your product itself.